**Q: A teammate said Anthropic has some Claude Code command for speeding up apps that call the Claude API. What is it called, and what does it actually do?**

The command is `/claude-api latency-optimize`. It comes from the Claude API skill, and you run it inside Claude Code:

```
/claude-api latency-optimize
```

It has two jobs. One is measurement: it shows where your application waits for the Claude API. The other is experimentation: it tests changes that shorten that wait without lowering output quality. Latency, the thing being reduced, is the time the model takes to process a prompt and generate an output. Anthropic recommends getting a prompt that works well before you try to reduce latency, since optimizing too early can hide what top performance looks like.